# Decision guide: which AI regulatory gap to fix first

In Step 4 of the reg-gap-analysis skill, part of the AI Governance plugin in Anthropic's claude-for-legal repository, Claude ranks the gaps between an AI regulation and a company's current practice. These questions follow the skill's four criteria.

**Is the gap a prohibition?** A gap that is a ban, as opposed to a process requirement, becomes the first priority whatever the enforcement date. The skill applies the same logic during research: any use case in the company's registry (its record of the AI it runs) that might touch a prohibited-practice category is checked and flagged as critical regardless of enforcement date.

**Does it carry a hard deadline with teeth?** The phrase means three things together: an effective date, active enforcement and real penalties.

**What does the fix cost relative to its impact?** The skill's own contrast is that updating policy language is cheap, while adding human oversight to a deployed system is not. Each gap already carries one of six effort labels:

- Policy update only
- Process change
- Product/system change
- New assessment required
- Vendor renegotiation
- Registration / filing

**How many use cases does it reach?** A gap touching several registry use cases outranks one confined to a single use case.

For builder contexts, the research also looks for model-level obligations, including technical documentation, training data transparency, copyright compliance and systemic-risk testing.

**What if the company chooses not to fix it?** The gap goes under Accepted gaps in the remediation plan, with a documented rationale and a record of who accepted the risk. The skill's reasoning is that documented acceptance is better governance than a gap left silently unaddressed. Requirements rated None go to the Already compliant list, which gives context for the legal or executive summary.